**Q: My Claude Code plugin eval finished and printed a table. How do I read the columns?**

The `claude plugin eval` summary has seven columns, as in this sample:

```text
CASE        WITH  W/OUT Δ      RUNS COST    NOTES
first-case  1.00  0.33  +0.67  6    $0.61
```

`CASE` names the test case. `WITH` is its score with the plugin loaded and `W/OUT` its score without the plugin. A positive `Δ`, like the +0.67 here, means the plugin raised the score. `RUNS` shows six, from three runs each way, and `COST` is a list-price estimate of the model calls. `NOTES` draws on the with-arm, the runs that had the plugin loaded: it shows the explanation from the highest-weight failing grader, or the run's error.